**I've called the Claude API with curl for ages and it works. What would I gain from switching to Anthropic's `ant` command-line tool?**

Mostly you stop hand-writing JSON. With `curl` you compose the request body yourself, while the `ant` CLI builds it from typed flags or from YAML supplied on stdin. A Messages API call looks like this:

```bash
ant messages create \
  --model claude-opus-5-6 \
  --max-tokens 1024 \
  --message '{role: user, content: "Hello, Claude"}'
```

List endpoints are the other big difference: `ant` paginates them automatically, so you don't write a loop to fetch one page after another. It can also inline files with `@path` references and extract response fields with `--transform`.